**When converting `created_at` for OCSF `time`, do I round to the nearest millisecond, or use epoch seconds?**

Neither. For a Security posture activity from Claude's Compliance API, the OCSF (Open Cybersecurity Schema Framework) 1.6.0 mapping has you convert the RFC 3339 `created_at` string to milliseconds since the Unix epoch and then truncate to a whole number. The fraction is dropped, not rounded. Copy the original string unchanged into `metadata.original_time` as well:

```json
{
  "time": 1794495872517,
  "metadata": { "original_time": "2026-11-12T15:04:32.517208Z" }
}
```

Here `.517208` seconds ends up as `517` milliseconds in `time`, and the remaining digits survive in `metadata.original_time`.